**User switches language halfway through a chat**

*When someone picks "reply in Spanish" in our UI, we regenerate the `system` string and carry on with the same Claude API conversation. The next response lags. What should we do differently?*

Rewriting `system` edits content that was already sent, and such an edit can restart the prompt cache. That is a likely source of the lag, because the prefix then has to be reprocessed before the first token arrives.

Leave `system` as it was and add a mid-conversation system message carrying the new instruction. It is an append-only form: it joins the end of the conversation, so the cached prefix stays unedited. Check the feature's current availability and request shape before building on it, then confirm from the usage data that cache reads continue after the switch.